A developer who wants to embed a webinar rather than an ordinary meeting can do so with the Zoom Meeting SDK, because the SDK is able to join both. Guidance on the webinar side, covering webinar-specific features and considerations, is collected in a file named `webinars.md`. It sits among the references of the `meeting-sdk` skill in the Zoom plugin for Claude, found under `partner-built/zoom-plugin` in the anthropics/knowledge-work-plugins repository on GitHub.